A developer might bring a Zoom REST API OAuth token, or a Zoom Marketplace JWT app-type token, to a task that calls for a Meeting SDK signature. Neither token is a Meeting SDK signature. The instruction for Claude in that situation is to "stop and clarify", and it is written into the Zoom plugin's Meeting SDK Signature Playbook in the GitHub repository anthropics/knowledge-work-plugins.